**Update External Storage (Claude API)**

Update External Storage is a beta Organization endpoint in the Claude API that renames External Storage or clears its name. External Storage is a bucket that an organization has registered from its own cloud account.

```
POST /v1/organizations/external_storage/{external_storage_id}
```

The endpoint works in any status, so the storage's current status does not limit a rename or the clearing of a name.